**The Claude desktop app is installed on my laptop, so I assumed it could use `http://localhost:3000/mcp` as a connector URL just like Claude Code does. Am I wrong?**

Yes, for a connector added by URL. A connector is how people using Claude see an MCP server, the program that supplies tools for Claude to call. When you add one by URL in the Claude desktop app, the connection comes from Anthropic's infrastructure over the internet rather than from your laptop. The same holds for claude.ai, the Claude mobile apps, and Cowork. A `localhost` address isn't reachable from Anthropic's side, so that URL won't connect. Claude Code differs because it runs on the same machine as your server. For the other surfaces, host the server at a public HTTPS URL.